The Datadog team's list of best practices, in Anthropic's article on Datadog's Temper kernel, ends with a test for agent-generated work: can a human hold each artifact in their head to comprehend it? If the answer is no, the team warns, "you're back where you started." Its advice is to keep every generated piece small enough to reason about.